Tomás, a graduate student who keeps his lab's analysis scripts in a shared repository, has heard that Claude Code can start work without him being at the keyboard. He asks a labmate how much setup a first attempt takes.

One command is enough to create it, according to the description of the Code with Claude session on building a proactive agent workflow with Claude Code. The feature is called a routine, and the command is:

```
/schedule
```

Attendees, the description says, leave "one /schedule command away from your first." It also says what routines are for: they turn Claude Code into a proactive teammate that reads the repository and opens a pull request before the developer's laptop is open. The session covers the trigger, context, and steering decisions behind any routine, which Tomás's own routine would involve as well.